**Four misconceptions about Claude Managed Agents streaming in PHP**

**"If `streamStream()` hangs, the agent must be slow."** A known cause lies on the client side. `$client->beta->sessions->events->streamStream()` opens an event stream with no fixed end, and the default PSR-18 HTTP client in PHP buffers responses, so it never hands control back. Supplying a streaming Guzzle client as the transporter fixes this:

```php
$streamingClient = new GuzzleHttp\Client(['stream' => true]);
$stream = $client->beta->sessions->events->streamStream(
    $session->id,
    requestOptions: ['transporter' => $streamingClient],
);
```

**"After that fix, every call needs the streaming client."** Only `streamStream()` does. An `events->send()` call, whether it carries a user message or a tool confirmation, stays on the default client and takes no `requestOptions`.

**"The `auto` permission policy means my code never has to approve anything."** A permission policy governs whether tool calls pause for the client. Under `auto`, a call for which no determination is reached pauses with the evaluated permission `ask`, the same outcome that `always_ask` gives. A client for an agent set to `auto` needs approval logic, and when the run is unattended that logic answers `deny`.

**"The confirmation belongs in the handler for `requires_action`."** A `session.status_idle` event whose stop reason type is `requires_action` says that the session is waiting on the client, but the reply is sent elsewhere. Inside the `foreach` loop, the `agent.tool_use` or `agent.mcp_tool_use` event with `evaluatedPermission === 'ask'` is the point at which the client sends its answer. On the `requires_action` idle event the loop neither confirms nor breaks. It moves on to the next event.